A consultation thread in Claude Managed Agents (beta) is created by the platform each time the primary thread consults its advisor model, and it terminates on its own when done. Its events typically run as follows:

1. `session.thread_created`
2. `session.thread_status_running`
3. `agent.thread_message_received` (the advice)
4. `session.thread_status_idle` with `stop_reason: end_turn`
5. `session.thread_status_terminated`

Step 3 isn't guaranteed to precede steps 4 and 5, so idle and terminated statuses are not evidence that the advice has arrived. Advisors can't be used on Amazon Bedrock.